To generate text with Claude from Ruby through Amazon Bedrock's `bedrock-runtime` endpoint, you need a Bedrock client and a Bedrock model ID such as `global.anthropic.claude-opus-4-6-v1`. In the Anthropic Ruby SDK that client is `Anthropic::BedrockClient.new`, available once `anthropic` is required. The answer is then read from `message.content.first.text`.

```ruby
require "anthropic"

client = Anthropic::BedrockClient.new

message = client.messages.create(
  model: "global.anthropic.claude-opus-4-6-v1",
  max_tokens: 256,
  messages: [{role: "user", content: "What is a Ruby symbol?"}]
)

puts message.content.first.text
```

The latest SDK defaults to API version `2026-10-21`, which Claude Opus 4.6 doesn't support on Bedrock, so pin an earlier SDK version for this model.